**Before I add another beta to our code-review tool: what's the test for whether Claude's thinking titles are a good fit?**

Check two conditions. The first is that you stream responses from the Claude Messages API and your users sit looking at no text while Claude thinks. The second is that what you want on screen during that time is a status line, not the reasoning itself.

A reviewer waiting while Claude reasons through a large diff meets both if a one-line note about the current step is all they need. Thinking titles are exactly those notes: short lines saying what Claude is working on, streamed during long reasoning.

If both conditions hold, stream the request, set `thinking.display` to `"titles"`, and send the `thinking-display-titles-2026-12-01` beta each time.